**Reading versus removing in the Zoom Clips API**

Clips, their collaborators and their comments can each be read with GET and removed with DELETE in the Zoom Clips API. The Clips reference in the partner-built Zoom plugin for Claude lists the operations as follows.

| Resource | Read | Remove |
|---|---|---|
| Clip | `GET /clips/{clipId}` (`GetClipById`) | `DELETE /clips/{clipId}` (`DeleteClip`) |
| Collaborators | `GET /clips/{clipId}/collaborators` (`GetClipCollaborators`) | `DELETE /clips/{clipId}/collaborators` (`DeleteCollaborator`) |
| Comments | `GET /clips/{clipId}/comments` (`Listclipcomments`) | `DELETE /clips/{clipId}/comments/{commentId}` (`Deleteacomment`) |

For clips and collaborators, the read and the removal share one path and differ only in HTTP method. `GetClipById` gets a single clip, while `DeleteClip` deletes it. That deletion is described as a soft delete, and the operation is filed under the Single tag. On the collaborators path, `GetClipCollaborators` gets the collaborators of a clip and `DeleteCollaborator` removes the collaborator from it.

Comments follow a different shape. `Listclipcomments` lists a clip's comments from the `/comments` path, but `Deleteacomment` uses a longer path that adds `{commentId}`, so the comment being deleted is named in the path alongside the clip.

One more read sits above all of these: `GET /clips`, with operation ID `GetUserClips`, lists all clips. The reference shows no DELETE operation on `/clips` itself.